Before approving a browser extension for his design studio, Kenji reads through every permission it asks for. One entry seems to let the extension keep more data on the machine than usual, and he wants to know what that is for.

The entry is `unlimitedStorage`, one of the permissions needed to install and use Claude in Chrome, the extension that lets Claude read, click, and navigate websites. Chrome sets normal limits on how much data an extension can store. This permission lets Claude store more data locally than those limits allow, for example the complex instructions for a detailed workflow. It is separate from the `storage` permission, which saves preferences so they are still there after the browser is closed and reopened. Both are required, so Kenji's colleagues grant both when they add Claude in Chrome from the Chrome Web Store.